**The data import finished, and the stored conversation had already lapsed**

Consider an async tool that imports a large dataset over many minutes while no requests go to the Claude Messages API. When your code finally sends the import's late result, a 404 comes back, and you must replay the conversation in full. Neither the tool nor the result is at fault. The conversation was held in a message thread (beta header `message-threads-2026-08-12`), which is short-lived by design, and the slow call outlasted it.